**Does the repository token go in the vault? (Claude Managed Agents, Ruby)**

In the Ruby pattern for mounting a repository, it goes on the resource. A vault is the store for MCP server credentials in Claude Managed Agents (beta), so what it holds here is the GitHub MCP credential. The token for the mounted repository travels with the repository's entry as `authorization_token`. Both arrive in a single `client.beta.sessions.create` call, along with the agent, the environment and `async_tools`.

```ruby
client.beta.sessions.create(
  agent: agent.id,
  environment_id: environment.id,
  async_tools: {type: "enabled"},
  vault_ids: [vault.id], # GitHub MCP credential
  resources: [{
    type: "github_repository",
    url: "https://github.com/org/repo",
    mount_path: "/workspace/repo",
    authorization_token: "ghp_your_github_token" # repository token
  }]
)
```